To run a callback on each prompt before Claude receives it, a Claude Agent SDK (Python) app registers the callback on its options. Since every prompt triggers it and no tool is involved, nothing needs filtering and no `matcher` argument is passed. The registration is an entry in the `hooks` dict of `ClaudeAgentOptions`, keyed by `"UserPromptSubmit"`, whose value is a list holding a `HookMatcher`.

```python
from claude_agent_sdk import ClaudeAgentOptions, HookMatcher

async def allow_all(input_data, tool_use_id, context):
    return {}  # {} allows the prompt

hooked_options = ClaudeAgentOptions(
    hooks={"UserPromptSubmit": [HookMatcher(hooks=[allow_all])]},
    setting_sources=[],
    permission_mode="default",
)
```